**How can I give an on-call engineer more Claude budget just while an outage is open?**

*We're on Claude Enterprise, and our responders hit their caps at the worst moments. I'd rather not raise them permanently.*

Use the Spend Limits API, which sets a spend cap for each Claude Enterprise member (it isn't offered to Claude Console organizations). The pattern has three moves: record the member's current cap, raise it when the incident starts, and roll it back once the incident is closed. Tie the raise to your incident management system so that it can't happen at will. One workable rule is to require a live incident ID that has this member assigned to it. You need an Enterprise Admin API key with `read:spend_limits` for reading and `write:spend_limits` for changing the cap.